**How to compact on the client without failing Claude's preserved-thinking check**

Claude models with preserved thinking, such as Claude Fable 5.1 and Claude Haiku 5.5, verify each replayed `thinking` block against the conversation that preceded it. When your application shortens history itself, the recommended shape is simple compaction.

1. **Wait for the tool round to finish.** If the latest assistant turn holds a `tool_use` whose `tool_result` has not yet been sent, do not compact. That turn has to return to the Claude API with its thinking intact.
2. **Summarize into one message.** The summary is an ordinary user message.
3. **Start the next request from the summary and the new user turn.** Replay no earlier turns and no earlier thinking.
4. **Log the event by name.** Compaction is the single sanctioned point at which the conversation prefix legitimately changes, so the logs should label it as compaction.

The history after step 3 looks like this:

```json
{
  "messages": [
    {"role": "user", "content": "Summary so far: we refactored the parser; two tests still fail."},
    {"role": "user", "content": "Fix the remaining two tests."}
  ]
}
```

No thinking block is present in that request, so nothing remains that could fail the check.

A common variant summarizes only the last N turns and discards everything else. It still qualifies as simple compaction, provided that nothing older than the summary goes out verbatim.

The same technique starts a fresh conversation from an old one. Reasoning does not transfer between conversations. A branch that replays the history unchanged up to the fork point keeps its thinking, and every other new conversation begins from a summary.